**Q: Where can I read about the security controls behind Claude Code, specifically how API requests get logged?**

Go to the Anthropic Trust Center at https://trust.anthropic.com. Claude Code is built on Anthropic's APIs, so the relevant material is about the API's security controls. The compliance artifacts published in the Trust Center give the details of those controls, and API logging procedures are among the topics they cover. When you search there, look for the API security controls, since those describe the layer that Claude Code is built on.